**The third-party SSH guide for Claude Desktop**

The third-party SSH guide is a separate set of setup instructions for SSH sessions, the Claude Desktop feature that runs Claude Code on a remote machine. It applies to organizations that run Claude Desktop on a third-party provider, and Amazon Bedrock is one such provider. People in those organizations follow that guide to set up SSH sessions rather than the standard connection steps.